**Q: I set `allowManagedDomainsOnly` to `True` in the sandbox options of my Python Agent SDK code so that other domain allow rules get ignored. Nothing changed. Why?**

The option has no effect when set via SDK options, so passing it from Python code does nothing. `allowManagedDomainsOnly` is listed in `SandboxNetworkConfig` as a `bool` with a default of `False`, but it works only in managed settings.

When it is set in managed settings, Claude Code ignores two kinds of entries that come from non-managed settings sources: `allowedDomains` entries, which name domains that sandboxed processes can access without approval, and `WebFetch(domain:...)` allow rules. To get that behavior, move the option out of the `sandbox` argument of `ClaudeAgentOptions` and into managed settings.